**Q: Some of the MCP clients we support have moved to the 2026-07-28 protocol revision, and others still use the older handshake. Do we need to ship two builds of our TypeScript stdio server?**

One server is enough if you start it with `serveStdio` from the TypeScript Model Context Protocol SDK. That function negotiates the protocol revision separately with each client, so the same server answers 2026-07-28 clients as well as clients that still open with the 2025-era `initialize` handshake. You hand it a single factory, a function that returns a new `McpServer` each time it is called:

```typescript
// One factory serves both protocol eras.
serveStdio(buildServer, {
  onerror: (error) => {
    console.error("Weather MCP Server error:", error);
  },
});
```